**The `reasoning` part in `gen_ai.output.messages`**

A `reasoning` part is the form a thinking block takes on a Claude Python SDK OpenTelemetry span. It shows up in `gen_ai.output.messages`, which is recorded only in content mode (`traces.content_mode` set to `content`), and it sits ahead of the `text` part when the model thought before answering. Its tokens are included in `gen_ai.usage.output_tokens`. In one traced stream, `claude-sonnet-5-5` counted syllables in a `reasoning` part before producing a 17-syllable haiku, and the span reported 167 output tokens. SDK span attributes are in beta and can change between versions.